# Lecture notes: from a tool description to a paused script

Programmatic tool calling on the Claude API lets Claude call a developer's tool from code running in a code execution container. It requires the code execution tool at `code_execution_20260120` or later. These notes follow one request to `claude-opus-5-6` that asks for the top 5 customers by revenue.

**The request.** It declares the tool version `code_execution_20260521`, while `query_database` lists `"allowed_callers": ["code_execution_20260120"]`. The mismatch is harmless. Both strings are accepted in `allowed_callers`, and either tool version satisfies a tool listing either caller.

**The script.** The tool's description says that it returns rows as JSON, which leads `claude-opus-5-6` to try parsing and processing the result in code:

```python
import json

rows = json.loads(await query_database({'sql': '<sql>'}))
top_customers = sorted(rows, key=lambda x: x['revenue'], reverse=True)[:5]
print(f'Top 5 customers: {top_customers}')
```

The sort relies on a `revenue` key in each row. The more fully a description documents the output format and schema, the better Claude can handle the response programmatically.

**The pending call.** Execution pauses at the `await`, and the client receives this block:

```json
{
  "type": "tool_use",
  "id": "toolu_def456",
  "name": "query_database",
  "input": { "sql": "<sql>" },
  "caller": {
    "type": "code_execution_20260120",
    "tool_id": "srvtoolu_abc123"
  }
}
```

Its first four fields are the ones a direct call also has. The `caller` field alone marks the block as coming from code execution.

**A detail that is easy to miss.** The request declared `code_execution_20260521`, yet `caller.type` reads `code_execution_20260120`. Response blocks always carry that tag whichever version was declared, so detection logic in a client should test for `"code_execution_20260120"`.